**Who supplies the expected answers in a classifier test**

The correct answers in a Claude Approvals classifier eval come from you. Claude's part at the start is helping to pick pull requests from the repository's past, and you label each with the result your custom classifier ought to return. After the classifier has been run across the selection, you see a count of the answers it got right. This workflow starts at the Claude Code prompt with `/eval-builder classifier` and the classifier's name, and it is part of the `/eval-builder` public beta.